SSO link, 2FA and organization membership all carry over from a Sentry user to the token that the user approves through the OAuth flow of Sentry's hosted MCP server, because the token is bound to that person. On that server, this user-bound token is what the `Bearer` scheme refers to. The point matters for the Sentry autofix quickstart, since `Authorization: Bearer <token>` is the only way an Anthropic vault presents MCP credentials; both `mcp_oauth` and `static_bearer` lack a field for a different scheme.